A batch workload that needs over 128,000 tokens of output in one turn should not move to Claude Opus 5.6, which returns an error above that figure. Keep it on its current model if that is Claude Sonnet 5, Claude Sonnet 5.5, Claude Opus 4.6, Claude Opus 4.7, Claude Opus 4.8, Claude Opus 5, or Claude Opus 5.5. Those models allow a batch `max_tokens` of up to 300,000 when the request includes the beta header `output-300k-2026-03-24`.